Microsoft Ads Skills by PaidSync.ai is a plugin listed in the Claude marketplace. It provides skills for Microsoft Advertising, also known as Bing Ads. The listing names six areas of work: account audit, search terms and negatives, a UET and conversion goal check, a Google Ads import check, Search campaign build, and results recap. UET is the tag that the plugin examines when it checks Microsoft Advertising conversion tracking.